A genealogy hobby site gives its research agent a link to an online parish index and expects a summary. The agent can run searches, yet it never reads the linked page, and nothing is reported as broken. The server is self-hosted Claude Managed Agents with `inference.provider` set to `vertex`.

That behavior matches what `vertex` supports. The `web_search` tool works with it and `web_fetch` does not, so an agent whose definition lists `web_fetch` runs without the tool and gets no error. To let the agent read pages, supply web access through a custom tool or an MCP server, since both are available with every provider.

Two more points apply to `vertex`. Async tools are supported, and fast mode (requested with `speed` set to `"fast"`) is not available at all, so leave `speed` out. Support can also vary by model and region.